`role_ids` is the field on a Claude Enterprise group that lists the IDs of the custom roles attached to it. The Admin API's custom role endpoints, `GET /v1/organizations/rbac_roles/{rbac_role_id}` and `GET /v1/organizations/rbac_roles/{rbac_role_id}/permissions`, turn those IDs into names and permissions. Role catalogs are kept per organization, whereas groups are shared across the parent organization. Fetching a role that belongs to another organization under the same parent therefore returns 404 for your key.